The `except` clauses for a Claude API Python stream name three SDK exception classes in a set sequence. `anthropic.APIConnectionError` comes first and means that the connection was lost, so the request can be retried. `anthropic.RateLimitError` follows and calls for a wait before the retry. `anthropic.APIStatusError` is last, covers other API errors, and exposes the status as `e.status_code`. The `try` encloses the entire `with` block.

```python
try:
    with client.messages.stream(
        model="claude-opus-5-6",
        max_tokens=64000,
        messages=[{"role": "user", "content": "Write a poem"}]
    ) as stream:
        for text in stream.text_stream:
            print(text, end="", flush=True)
except anthropic.APIConnectionError:
    print("\nConnection lost. Please retry.")
except anthropic.RateLimitError:
    print("\nRate limited. Please wait and retry.")
except anthropic.APIStatusError as e:
    print(f"\nAPI error: {e.status_code}")
```